**Forking a session in the Claude Agent SDK**

Forking is a Claude Agent SDK operation on a session, which is the conversation history (prompts, tool calls, tool results and responses) that the SDK accumulates while an agent works. A fork is a new session whose history begins as a copy of the original's and then diverges. It receives a session ID of its own. Nothing about the original changes: it keeps the same ID and the same history. Afterward there are two independent sessions, and each one can be resumed separately.